A hospital operations manager has to propose a new shift-handover process. She has months of background in her head and worries that the finished proposal will make sense only to her. Anthropic publishes a skill for this kind of writing. A skill is a folder of instructions that Claude loads to handle a specialized task, and this one, doc-coauthoring, lives at `skills/doc-coauthoring/SKILL.md` in the GitHub repository anthropics/skills.

The skill guides a user through a structured workflow for co-authoring documentation, proposals, technical specs, decision docs and similar structured content. Its description names three aims: helping the user transfer context efficiently, refining the content through iteration, and verifying that the doc works for readers. For the manager, that means getting her background across to Claude, improving the draft in rounds, and checking that colleagues can follow it.